**One MCP tool is gone while the rest of the server works**

A single tool can vanish from a Model Context Protocol (MCP) server in Claude Code while its siblings remain usable. Look at that tool's top-level property names: each needs 1 to 64 characters drawn only from ASCII letters, digits, `_`, `.`, and `-`. Then check that the schema validates against the JSON Schema draft 2020-12 meta-schema, unless it declares a different dialect. Both are API rules tested as the server's tools load. Except when feature flag fetching is on and the flags are still pending, failing one gets the tool excluded for an invalid input schema.